**Q: With the Zoom Windows Meeting SDK, I assume each `GetMeetingAudioController()` call creates a new object, so I should fetch it once and thread that pointer through all my functions. Correct?**

No, repeated calls return the same instance. The SDK architecture guide in the Zoom plugin (anthropics/knowledge-work-plugins) describes every feature controller as a singleton, meaning a single shared instance, accessed through `meetingService`, the `IMeetingService` object:

```cpp
// Always returns the SAME instance
IMeetingAudioController* ctrl1 = meetingService->GetMeetingAudioController();
IMeetingAudioController* ctrl2 = meetingService->GetMeetingAudioController();
// ctrl1 == ctrl2 (same pointer)
```

Since both variables hold the same pointer, you can ask `meetingService` for the controller wherever your code needs it, and there is no need to pass controller pointers around. The same holds for the other feature controllers, such as chat or screen sharing.